**Did Claude Sonnet 3.7 get new editor commands?**

*Writing up our integration history. I had assumed the text editor tool gained features for Claude Sonnet 3.7. True?*

It gained none. Version `text_editor_20250124` was optimized for Claude Sonnet 3.7, yet its capabilities were identical to those of the previous version, `text_editor_20241022`. Both offered the `view`, `create`, `str_replace`, `insert` and `undo_edit` commands for working with files. What arrived with `text_editor_20250124` was standalone documentation for the text editor tool, introduced on March 13, 2025. Use that date in your history, since it differs from the digits in the version string. The command set first changed with `text_editor_20250429` for Claude 4, released on April 29, 2025, which removed `undo_edit`.